**Decision guide: stay on Claude Haiku 4.5 or choose a current model?**

Claude Haiku 4.5 provides a 200K-token context window, 64K max output and manual extended thinking, at $1 input and $5 output per million tokens (MTok). Compare your needs with the current lineup.

**You want the current Haiku.** Claude Haiku 5.5 raises the context window to 1M tokens and max output to 128K. Its pricing starts from $0.10 input / $0.50 output per MTok.

**You need more recent knowledge.** The reliable knowledge cutoff is the date through which a model's knowledge is most extensive and reliable. For Haiku 4.5 it is February 2025 (its training data cutoff is July 2025). Haiku 5.5 and Claude Fable 5.2 reach June 2026, while Claude Opus 5.6 and Claude Sonnet 5.6 reach October 2026.

**You want to steer thinking with effort.** Adaptive thinking lets the model decide how much to think, guided by the effort parameter. Haiku 4.5 has neither: it uses `thinking.type: "enabled"` with `budget_tokens`. Haiku 5.5 uses adaptive thinking and defaults to `medium` effort on the Claude API.

**You are looking beyond Haiku.** Fable 5.2, Opus 5.6 and Sonnet 5.6 all offer 1M context, 128K max output and adaptive thinking that is always on.

| Model | Input / output per MTok | Default effort (Claude API) |
| :-- | :-- | :-- |
| Claude Fable 5.2 | $8 / $40 | `high` |
| Claude Opus 5.6 | $4 / $20 | `medium` |
| Claude Sonnet 5.6 | $2 / $10 | `medium` |